Luis, a backend developer at a travel startup, wrote a parser that expects a bare JSON array of his company's Claude automation accounts. It fails on the first response because the top level is an object.

The List Service Accounts endpoint (`GET /v1/organizations/service_accounts`) of the Claude API's beta organization API returns an object with two fields. `data` is an array of `BetaServiceAccount` objects, one per service account. `next_page` is either a string, the opaque cursor for the following page, or null when there are no more results. A final page, with most account fields trimmed, has this shape:

```json
{
  "data": [
    {
      "id": "svac_01SDCCSbTxrXDpWc1phhtcfK",
      "name": "ci-deploy-bot"
    }
  ],
  "next_page": null
}
```

Luis loops over `data` and types `next_page` as nullable. His calls need an OAuth access token with the `org:admin` scope; Admin API keys are not accepted.